**I'm new to all this, and I keep wondering why a software company like GitLab would team up with Anthropic for generative AI. What was its reasoning?**

GitLab concluded that collaborating with an AI company like Anthropic would be the most effective way to integrate generative AI into its platform. Jessie Young, a Principal Engineer at GitLab, explained the thinking in Anthropic's customer story: "As a company that specializes in APIs, we wanted to weave AI into various features without reinventing the wheel." Young said the partnership gave GitLab access to "powerful and easy-to-use AI models that could seamlessly integrate with our platform."